**Why one Cowork cloud session can show several anonymous IDs**

A Cowork session can stop running between prompts, for example when a task sits idle, and resume later under the same `session.id`. For a session in the cloud, each such resume can bring a new anonymous identifier in its OpenTelemetry events, so several different values can appear for one session. The field in question is `user.id`. Its general meaning is an anonymous identifier for the device or installation, but cloud sessions fill it with a random value that has no link to the account or the device. Cowork monitoring covers Team and Enterprise plans.